**My single cache marker has worked fine so far. What signs would tell me it's time to add a second one?**

For Claude API prompt caching, three situations call for more than one `cache_control` breakpoint:

1. A growing conversation pushes your breakpoint 20 or more blocks past the last cache write. The earlier entry then sits outside the lookback window, the range searched for a prior entry.
2. Sections of the prompt update at different frequencies. System instructions that rarely change and RAG (retrieved document) context that changes daily can be cached separately with two breakpoints.
3. You need explicit control over what gets cached in order to optimize cost.

If none of these describes your app, a single breakpoint at the end of the static content is sufficient in most cases.